**Does an empty `methods` list mean a Claude Tag entry matches nothing?**

*My report treats blank `ports` and `methods` in Claude Tag rule events as "no traffic matches." A colleague says that's backwards.*

Your colleague is right. In the Activity Feed events `ccr_agent_proxy_rule_created` and `ccr_agent_proxy_rule_updated`, those two fields list the ports and methods of a Bundle's domain entry, and a field is empty when the entry matches all of them. When a long port list was cut, `ports_truncated` is `true`.

One exception affects your report. If the organization uses a customer-managed encryption key or couldn't be checked for one, fields such as `hosts` and `methods` are empty whatever the change was, so an empty value says nothing about scope there. The Claude Tag API is in beta for Claude Enterprise organizations only.